**Q: Latency matters a lot in our chat widget, so I'd like a recent Sonnet with thinking switched off. Surely the newest one lets me do that?**

The newest one is the one that doesn't. Thinking can't be turned off on Claude Sonnet 5.6, and it returns a 400 if you send the `between_tools` thinking type.

Claude Sonnet 5.5, the previous Sonnet, is still served and does have an off switch. Set the request's `thinking` parameter like this:

```
thinking: {type: "between_tools"}
```

Keep `effort` at `high` or below when you send it, because that is the range in which `between_tools` turns thinking off. Don't reach for `thinking: {type: "disabled"}` on Sonnet 5.5, since that value returns a 400 there.